The `anthropic_beta_tunnel_certificate` data source in the Anthropic Terraform provider exposes five read-only attributes, all Strings: `archived_at`, `created_at`, `expires_at`, `fingerprint` and `id`. The `id` attribute holds the ID of the certificate, in the form `tcrt_...`. Each attribute can be referenced once the data source is declared with its two required arguments:

```hcl
data "anthropic_beta_tunnel_certificate" "example" {
  certificate_id = "tcrt_..."
  tunnel_id      = "tnl_..."
}

output "id" {
  value = data.anthropic_beta_tunnel_certificate.example.id
}
```